**Tools of the Kiwi.com connector**

Kiwi.com's connector for Claude, a flight search connector listed in the Claude marketplace, provides two tools. The first is named `search-flight` and the second is named `feedback-to-devs`. These are the only entries under the Tools heading of the listing:

```
search-flight
feedback-to-devs
```